Split metadata is a method for OAuth sign-in through an MCP tunnel in Claude Enterprise. After the authorization server has a tunnel route, you edit two metadata documents, the authorization server's and the MCP server's, to send Claude to that route. Every client that reads them then receives tunnel hostnames. As a result, clients on your own network, such as Claude Code on a member's computer, can't sign in. With such clients, choose the Tunnel OAuth configuration connector setting instead.